# Design note: planning how to measure Claude Code adoption

**Goal.** An organization wants to understand developer usage patterns, track adoption, and measure how Claude Code affects engineering velocity. Claude Code's analytics dashboards serve these purposes, and what they report depends on the plan.

**Team and Enterprise users.** The dashboard for Claude for Teams and Claude for Enterprise provides:

* usage metrics: daily active users and sessions, suggestion accept rate, and lines of code accepted
* contribution metrics through GitHub integration: PRs and lines of code shipped with Claude Code assistance
* a leaderboard of top contributors, by pull requests or by lines of code
* contribution data as a CSV download for custom reporting

**API users.** Customers on the Claude Console use platform.claude.com/claude-code instead, which offers usage metrics, spend tracking and team insights.

**Constraints to confirm first.** Contribution metrics are in public beta and reach only repositories on github.com. The dashboard is limited to usage metrics for GitHub Enterprise Server repositories, for organizations with Zero Data Retention enabled, and for organizations with customer-managed encryption keys. A plan that depends on PR figures should check all three.

**People needed.** Enabling contribution metrics takes two roles. A GitHub admin installs the Claude GitHub app, found at github.com/apps/claude, on the organization's GitHub account. An Owner then visits claude.ai/admin-settings/claude-code to enable the Claude Code analytics feature and the "GitHub analytics" toggle, authenticates with GitHub, and chooses which GitHub organizations are analyzed.